**My Messages API request with async tools came back as a 400. What is the `messages.2.content.0` at the front of the message, and did Claude run at all?**

Claude didn't run. Validation errors for a Claude Messages API request that uses async tools (one with the wait tool, a running result, or a late result) are generally 400 `invalid_request_error` responses, and the API returns them before it calls Claude.

The prefix is a path. Most of these messages start with the location of the block or field that caused the error. Positions count from zero, so `messages.2.content.0` points to the first content block of the third message in `messages`. Look at that block first, then read the rest of the message for the rule that it broke.